Background workers at a subtitle-generation service come and go with load. To tell Anthropic which film studio a job belongs to, each fresh worker registers the studio and holds the result in memory. After a busy week, one studio has been registered many times over.

What the workers keep creating are Claude API user profiles, the records that let Anthropic tell one end customer's traffic from another's. `POST /v1/user_profiles` isn't idempotent, so each call produces a new profile, even when `reference_id` (the service's own customer ID) matches an existing one.

A studio should have a single profile. The create call returns an object whose `type` is `"user_profile"` and whose `id` looks like `uprof_011CZkZCu8hGbp5mYRQgUmz9`. The service saves that `id` on the studio's customer record, for example at onboarding. Every worker then reads the ID from that record and never creates a profile of its own.